A dashboard, team-by-team analyses and a prioritized roadmap were the outputs of one company's effort to find its engineering bottlenecks with Claude Cowork. The inputs were three connected systems: Slack, Jira and the org database. Anthropic wrote on April 9, 2026 that Product and Design Ops went on to copy the result for their own use. The company was Zapier.